To see how tickets get their labels, a developer at a smart thermostat maker sets `thinking: {"type": "adaptive", "display": "summarized"}` on Claude API requests to Claude Haiku 5.5. Some responses now include a `thinking` block, a summary of how the classification was reached. Others have none, since thinking can be skipped on a simple ticket. The router needs one way to find the answer in both cases.

`message.content` holds content blocks, and each has a `type`. Anthropic's Python ticket routing example picks by type, taking the first block whose type is `text`:

```python
summary_and_intent = next(
    (block.text for block in message.content if block.type == "text"), ""
)
```

The second argument to `next` makes an empty string the result when no text block exists. The example runs this line only after confirming that `message.stop_reason` is not `"refusal"`.